**Claude Fable 5.2 uses up its budget before writing any text. Options?**

You have two, and either addresses the cause, which is that thinking tokens count toward `max_tokens`.

1. Raise `max_tokens` so that the `thinking` block has room and the text can follow it.
2. Choose a lower effort level. Effort is the parameter that controls how deeply Claude Fable 5.2 thinks, and its default is `high`.

The symptom to confirm is `stop_reason: "max_tokens"` on a response that has a `thinking` block and no text. Asking for less thinking in the prompt isn't a third fix, since such a line doesn't keep Claude Fable 5.2 from thinking at `medium` effort and above. Disabling thinking or setting `budget_tokens` manually returns a 400 error on this model.